# How to commit shared Claude Code settings for a team

A team shares Claude Code configuration by committing `.claude/settings.json` at the top of its repository. This walkthrough covers four keys.

1. Write the permission rules. `allow` lets npm scripts run without a prompt, `ask` makes Claude Code confirm git push commands, and `deny` blocks reads of env files and the secrets folder.
2. Register the team's plugin marketplace with `extraKnownMarketplaces`, then switch on one of its plugins with `enabledPlugins`.
3. Sandbox commands, with a writable build directory and npm and example.com allowed in advance.
4. Set `plansDirectory` so plan files stay inside the repository.

```json
{
  "permissions": {
    "allow": ["Bash(npm run *)"],
    "ask": ["Bash(git push *)"],
    "deny": ["Read(./.env)", "Read(./.env.*)", "Read(./secrets/**)"]
  },
  "extraKnownMarketplaces": {
    "acme-tools": {
      "source": { "source": "github", "repo": "acme-corp/claude-plugins" }
    }
  },
  "enabledPlugins": { "code-formatter@acme-tools": true },
  "sandbox": {
    "enabled": true,
    "filesystem": { "allowWrite": ["/tmp/build"] },
    "network": { "allowedDomains": ["registry.npmjs.org", "*.example.com"] }
  },
  "plansDirectory": "./plans"
}
```

Tell teammates three things after they clone. First, the allow rule and the marketplace entry take effect only after each person trusts this folder itself, not just a parent folder, while the deny and ask rules apply in every session, trusted or not. Second, a plugin from an external source such as a GitHub repository still has to be installed once by each person. Third, the `Read` deny rules cover Claude Code's file tools and the file commands it recognizes, such as `cat`, but some Bash commands can still read a covered file, such as `grep -r` run from the directory that contains it.

These values illustrate the shape of the file and are not a recommended baseline.